**Q: If a developer accepts a big edit from Claude Code and deletes half of it the next day, does "Lines of code accepted" go down? And do removals count at all?**

The total stays where it was, because lines deleted later don't reduce it. In the Claude Code analytics dashboards, "Lines of code accepted" is the total number of lines that Claude Code's Edit and Write tools added or removed in accepted edits. Removals therefore count when they're part of an edit that was accepted. Rejected suggestions are excluded. The definition is the same on the Teams and Enterprise dashboard at claude.ai/analytics/claude-code and on the Claude Console dashboard for API customers at platform.claude.com/claude-code.